The classic Zoom OAuth scopes `meeting:read` and `meeting:read:admin` are associated with the APIs for past-meeting data. Five such APIs appear under each scope: Get past meeting details, Get past meeting participants, List past meeting instances, List past meeting's poll results and List past meetings' Q&A. The first scope is described as "View your meetings" and the second as "View all user meetings". The Zoom plugin for Claude, a partner-built plugin in anthropics/knowledge-work-plugins, lists these associations in its classic scopes reference.